Two details must accompany each task that comes out of an incident write-up in Anthropic's "Ship Your First Managed Agent" workshop: the team that owns it and its priority. An action item missing either one falls short of what the workshop's fictional e-commerce team expects from a postmortem. The expectation is recorded in the postmortem conventions file, found at `memory-seed/postmortem-conventions.md` in the workshop's folder of the GitHub repository anthropics/cwc-workshops.